Screenshots from forums, half of them cropped, are what a language-exchange app's developer has collected while trying to piece together the instructions Claude Sonnet 5 runs under on claude.ai. She wants to study them before drafting the instructions for her own conversation-practice tutor.

The patchwork is unnecessary, because the text is published. The system prompt, the standing instructions given to the model, is at https://platform.claude.com/docs/en/release-notes/system-prompts/claude-sonnet-5.

Its scope is specific: this is the system prompt that Claude Sonnet 5 uses on claude.ai and in the Claude apps. She can read it as a reference while writing her tutor, which calls `claude-sonnet-5` through the Claude API. For advice aimed at her own prompts, Claude Platform also has "Prompting Claude Sonnet 5", covering behavioral differences and prompting patterns specific to that model, at https://platform.claude.com/docs/en/build-with-claude/prompt-engineering/prompting-claude-sonnet-5.